A local Model Context Protocol (MCP) server often takes flags of its own, like `--port 8080`, and Claude Code needs to know those flags aren't meant for `claude mcp add`. With nothing dividing the two, it would attempt to read the server's flags as Claude Code options. The divider is a double dash, `--`: `--transport`, `--env` and `--scope` go to its left, while the stdio server's command and arguments go to its right and pass through unchanged.

```bash
claude mcp add --env KEY=value --transport stdio myserver -- python server.py --port 8080
```